Converting decades-old spreadsheet macros into Python scripts is the job of an internal migration tool, and its author keeps adding "work harder on this" to the prompt. He would rather have a real setting for how much work the model puts in.

Claude Managed Agents (beta) has one: the effort level, stored on the agent, which is the reusable configuration of model, system prompt and tools. A plain model ID string has no room for it, so `model` is passed as an object with an `effort` field:

```python
agent = client.beta.agents.create(
    name="Macro migrator",
    model={"id": "claude-opus-5-6", "effort": "high"},
    system="You convert spreadsheet macros into Python scripts.",
)
```

This Python SDK call uses the string form. The five accepted strings are `low`, `medium`, `high`, `xhigh` and `max`. An object works too, so `"effort": {"type": "high"}` is another valid way to write the same level.